Product counsel wants to forward a triage result to an outside vendor so its team understands the conditions for launch. He would like the analysis kept protected while the vendor still gets something useful. The use-case-triage skill in Anthropic's privacy-legal plugin (repository anthropics/claude-for-legal) counts vendors among the destinations that waive privilege protection. When a destination looks outside the privilege circle, the skill tells Claude to flag it and offer three options: (a) the privileged version for legal only, (b) a sanitized version for the broader channel, or (c) both. It also tells Claude not to silently apply a privileged header and then help paste the text somewhere the header won't protect it. He can choose both, keeping the privileged version inside legal and sending the vendor the sanitized one.